**Q: We route Claude Code through a gateway, and the `/model` picker used to list the gateway's models automatically. After an update they're gone. What happened?**

Discovery became opt-in. In Claude Code versions 2.1.126–2.1.128, the `/model` picker automatically listed models from the gateway's `/v1/models` endpoint when `ANTHROPIC_BASE_URL` pointed at an Anthropic-compatible gateway. Version 2.1.129 changed that, so the lookup only happens if you ask for it with an environment variable:

```bash
export CLAUDE_CODE_ENABLE_GATEWAY_MODEL_DISCOVERY=1
```

With `CLAUDE_CODE_ENABLE_GATEWAY_MODEL_DISCOVERY=1` set, gateway `/v1/models` discovery feeds the `/model` picker again.